Square, according to the connector map of Anthropic's Small Business plugin, is a connector holding orders with line items, a catalog with images, inventory counts, payments and payouts. Its payments listing covers one location per call, so skills iterate over locations. The map also warns that payouts can be structurally absent on a production account, so that data is not present in every case.